**Q: How do I get an unauthorized participant to authorize my Zoom App from inside the app?**

Give them a button that calls `zoomSdk.promptAuthorize()`, the Zoom Apps SDK method that prompts for authorization. The Guest Mode example in the Zoom plugin of Anthropic's knowledge-work-plugins repository awaits that call in the click handler of an authorize button and wraps it in try/catch so that a failed prompt is logged:

```javascript
document.getElementById('authorize-btn').addEventListener('click', async () => {
  try {
    await zoomSdk.promptAuthorize();
  } catch (e) {
    console.error('Authorization prompt failed:', e);
  }
});
```

The example shows an authorize button both to guests and to Zoom users who haven't yet authorized the app, and it lists `promptAuthorize` among the capabilities passed to `zoomSdk.config`.